**A `ui.render` hook for a notes pane in a Claude Code mod**

The `ui.render` hook returns what a Claude Code mod draws in a pane. This JavaScript hook calls `next(e)` for other panes, gets elements from `$.ui.resolve(e)`, and returns a column `Box` with an `Input` and one row per note. Each row's `Button` has its own `key`, and each callback changes the list, redraws, and saves.

```javascript
let notes = []

on('ui.render', { component: 'Pane' }, async ($, e, next) => {
  if (e.requestId !== 'notes') return next(e)
  const { Box, Text, Button, Input } = $.ui.resolve(e)
  const redraw = () => $.ui.invalidate('ui.render')

  return Box({
    flexDirection: 'column',
    children: [
      Input({
        key: 'new-note',
        label: 'Note',
        placeholder: 'Type a note and press Enter',
        value: '',
        submitLabel: 'add',
        autoFocus: true,
        onSubmit: async (value) => {
          if (!value.trim()) return
          notes = [...notes, value.trim()]
          redraw()
          await $.store.set('notes', notes)
        },
      }),
      ...notes.map((note, i) =>
        Box({
          flexDirection: 'row',
          columnGap: 1,
          children: [
            Button({
              key: 'delete-' + i,
              label: 'x',
              plain: true,
              onPress: async () => {
                notes = notes.filter((_, j) => j !== i)
                redraw()
                await $.store.set('notes', notes)
              },
            }),
            Text({ children: [note] }),
          ],
        }),
      ),
    ],
  })
})
```